**Q: My Claude Desktop on 3P export only brought over sessions, their output files and project names. Why so little?**

That is what an export moves when either device runs a version earlier than Claude Desktop 4.23118.0. For an export in Claude Desktop on third-party (3P), both the old and the new device need version 4.23118.0 or later, so update whichever one is behind before you export. The two devices also need the same operating system (macOS, Windows or Linux) and the same organization. Designs and slide decks have a higher requirement: they move only when both devices run Claude Desktop 18.19841.0 or later.